**Exercises with solutions: Claude projects in the Compliance API**

These exercises concern the project endpoints, which are available only to Claude Enterprise organizations. A project bundles related chats with custom instructions, knowledge base content, and attached files or text documents.

**Exercise 1.** Name the four project endpoints. Does the new projects experience need different ones?

*Solution.* List projects, Get project details, List project attachments, and Get project document content. The same endpoints return projects in the new projects experience, where Claude runs the work in remote sessions.

**Exercise 2.** Two attachments share a `created_at`. Which comes first?

*Solution.* Attachments sort by `created_at` ascending, and `id` decides ties. If the project is in the new projects experience, file path sets the order instead.

**Exercise 3.** Will the newest project be at the top of List projects?

*Solution.* No. Projects sort by creation date ascending, so the oldest lead.

**Exercise 4.** A script reads `tags` from List projects entries and tests for `null` to detect untagged projects. Find two errors.

*Solution.* List projects doesn't return tags; Get project details does. The `tags` object is also never `null`. As with a chat's tags, it is `{}` in cases such as a deleted project or an organization ineligible for tags, and the request returns a 503 error when the API can't read the tags.

**Exercise 5.** A project's tag value changed, yet `updated_at` did not. How do you detect the change, and what do you learn?

*Solution.* Read `claude_project_tags_updated` in the Activity Feed. It lists the IDs of the changed tag keys and omits both key text and values. An Enterprise Admin API key with the `read:project_tags` scope can get a tag key's text by its ID.